A language-tutoring app gets errors from the Claude API after its developer typed model names from memory, keeping the dot in one version number and adding a zero to another. Aliases, the short identifiers of current Claude models, write versions with hyphens instead of dots: Claude Opus 5.6 is `claude-opus-5-6`. Whole-number versions carry no minor suffix, giving `claude-opus-5`, `claude-sonnet-5`, `claude-fable-5` and `claude-mythos-5` (Claude Mythos 5 is for verified organizations only).

The pattern helps him spot typos, but it is no basis for constructing IDs, because an incorrect ID causes an API error. He should use exact listed IDs, which the Models API can supply. This Python SDK snippet uses a `client` to map display names to real IDs:

```python
ids = {m.display_name: m.id for m in client.models.list()}
```